**Q: I build evals of Claude apps for clients. While one was still mulling over the scoring criteria, I ran three cases to save time, and she was annoyed. It cost pennies. Was I wrong?**

**A:** Yes, and the amount is beside the point. No paid call, not even a small pilot, should start while a design question such as the rubric (the scoring criteria) is still open. Sliding quietly from "let's refine the rubric" to "I ran it" costs trust faster than it costs tokens. Settle the open question, then get an explicit go-ahead from the eval's owner before the first paid call is made.